Two designers disagree about which document has the final say on company wording, and the project manager between them wants the official one. If the company uses Box, the cloud file storage service, it is a likely place: the search strategies of Tribe AI's Brand Voice plugin for Claude Cowork say Box often contains the "source of truth" brand guides as PDFs or Word docs. The plugin's discover-brand skill searches Box in two ways. Folder searches use "Brand Guidelines", "Marketing Assets", "Brand Kit", "Style Guide" and "Sales Collateral". Document searches use "brand guide" and "style guide" (as PDF, DOCX or Word files), plus "messaging document" and "brand standards". Official brand documents, shared decks and style guides frequently live in Box, according to the same strategies.